**The Claude Tag session sandbox**

The sandbox is the isolated place where every Claude Tag session runs, and it comes with a standard set of preinstalled tools. Projects that need more, such as a particular language runtime or a database client, can add it in two places. For every session in a channel, an admin puts the install commands in the setup script of the environment that the channel's sessions run on. For a single GitHub repository, the install commands go in that repository's `CLAUDE.md`.